**Every web call errors, yet the session is alive**

An agent in Claude Managed Agents (beta header `managed-agents-2026-04-01`) may get error results back from all of its `web_search` calls, or all of its `web_fetch` calls, while the session carries on. One cause lies outside the agent's configuration: an administrator has switched the matching capability off for the organization. Disabling web search affects `web_search`, and turning off web fetch affects `web_fetch`. Both controls are on the Claude Console's Capabilities page (platform.claude.com/settings/capabilities).